A plugin author relies on features that exist only in recent Claude Code releases. He wants people on other releases to get a plugin version that suits them.

Claude Code 2.1.323 added the field `engines["claude-code"]` to `plugin.json`, and it states the range of Claude Code versions that the plugin is meant for. When the running Claude Code falls outside that stated range, the plugin is not installed, not updated and not loaded. Install and update also use the range when choosing among a plugin's versions: they pick the newest plugin version that fits. The author therefore declares a range under `engines["claude-code"]` in each release of his plugin, and a user on an older Claude Code receives the newest release whose range includes that version.